Pub-quiz hosts complain that a question generator's answers about record holders are out of date. The developer needs Claude to check live results. The web search tool (`/v1/messages` with `web_search`) returns real-time search results in the API response.

In the Messages API, the tool is eligible for HIPAA readiness and for zero data retention (ZDR), both Legacy ZDR and the beta Enterprise Frontier Safeguards (EFS) ZDR, but the version matters. `web_search_20260209` and later versions use dynamic filtering, which relies on code execution, so by default they are not eligible for any of the three arrangements. Dynamic filtering is turned off with this setting on the tool:

```json
"allowed_callers": ["direct"]
```

An organization with one of these arrangements should set it explicitly on those versions and should not rely on the API to block an ineligible request.